How much should a meeting-notes product spend on each summary? Its founder wants a dial that trades some quality for quicker, cheaper responses, and isn't sure where Claude Sonnet 5 sits when nothing is configured.

That dial is the effort parameter. It tunes Claude's intelligence against token spend, so capability can be exchanged for faster speed and lower costs. On Claude Sonnet 5 the default is `high`, unchanged from Claude Sonnet 4.6, and `high` balances token usage and intelligence for most use cases. A request that doesn't set effort therefore runs at `high`.

The founder can treat the default as a baseline and experiment with the other levels (`low`, `medium`, `xhigh` and `max`) to tune token usage and intelligence further. At `high`, `max_tokens` should leave room for thinking, since it caps thinking and response text together.